**Remote connectors: the default in Claude**

Remote connectors link Claude to tools through the web, and they make up the majority of Claude's connectors. They are the default choice because they work everywhere a person uses Claude: web, mobile, Cowork, Claude Desktop and Claude Code. The alternative, a desktop extension, runs locally and is meant for cases such as a tool on the user's own computer or one with no cloud version.